Queuing a Claude prompt for asynchronous processing from Java takes three nested builders: message parameters, a request that labels them with a custom ID, and the outer batch parameters that collect requests through `addRequest`.

```java
BatchCreateParams params = BatchCreateParams.builder()
    .addRequest(BatchCreateParams.Request.builder()
        .customId("request-1")
        .params(BatchCreateParams.Request.Params.builder()
            .model("claude-opus-5-6")
            .maxTokens(16000L)
            .addUserMessage("Explain how tides work")
            .build())
        .build())
    .build();

MessageBatch batch = client.messages().batches().create(params);
```

Import `BatchCreateParams` and `MessageBatch` from `com.anthropic.models.messages.batches`, then read `batch.id()` and `batch.processingStatus()`. The Anthropic Java SDK's entry point to the Message Batches API here is `client.messages().batches().create`.